**Q: I'm building a signup form and want to run it through Anthropic's accessibility-review skill. Does its WCAG list cover things like error messages and field labels, or is it mostly about color?**

It covers both of those. The accessibility-review skill in Anthropic's Design plugin keeps a WCAG 2.1 AA quick reference, and its Understandable heading has three criteria. Criterion 3.2.1 says behavior should be predictable on focus, with no unexpected changes. Criterion 3.3.1 is error identification, meaning the error is described. Criterion 3.3.2 asks for labels or instructions for inputs. A separate heading, Robust, holds a single criterion, 4.1.2, which requires a name, role and value for all UI components, and your form's controls would fall under it too.